**Q: What does the chain runner in the Zoom plugin's authorization examples do, step by step?**

`executeAuthorizedChain(operations, accessToken)` is an example for your own backend, found in the Zoom plugin's authorization-patterns reference (anthropics/knowledge-work-plugins repository). It first obtains the token's scopes from the helper `getTokenInfo` and splits the scope string on spaces. Next it calls `validateChainPermissions`, which checks all required scopes upfront, and throws if that check fails:

```javascript
const tokenInfo = await getTokenInfo(accessToken);
const tokenScopes = tokenInfo.scope.split(' ');

const validation = await validateChainPermissions(operations, tokenScopes);
if (!validation.valid) {
  throw new Error(validation.message);
}
```

The operations then run in sequence. Each `op.execute` receives the access token and the results accumulated so far, and every successful step is recorded:

```javascript
const result = await op.execute(accessToken, results);
results.push({ name: op.name, success: true, data: result });
```